# Two Session-Centered Scenarios in the Zoom Plugin's Video SDK Flutter Guide

The Zoom plugin is a Claude plugin for planning, building and debugging Zoom integrations. It lives in Anthropic's `knowledge-work-plugins` GitHub repository under `partner-built/zoom-plugin`. Its Video SDK skill contains a Flutter guide, and one file of that guide, `skills/video-sdk/flutter/concepts/high-level-scenarios.md`, sketches four kinds of app that a developer might build with the Zoom Video SDK in Flutter:

1. a custom mobile collaboration room
2. a telehealth or support session app
3. a live class or cohort experience
4. an event companion app

The first two scenarios show different ways of organizing a session.

**The collaboration room.** Here the participants are teams. They join named sessions, and they do so inside a branded Flutter UI rather than a generic one. To let the team work together, the guide points to three tools: chat, the command channel and share helpers.

**The telehealth or support app.** This scenario is organized around appointments. For each appointment, the backend issues a session token, so token creation belongs to the server side and follows the appointment schedule. The app itself controls audio and video, and the guide calls for strict permission and consent flows around that control.

Read together, the two sketches emphasize different things. The collaboration room is described through its interface and its collaboration features, while the telehealth or support app is described through who issues the token and how audio and video are governed.